**Lots of our dashboard clients watch the same session, and new ones have started getting a `429` when they open an event stream. Why? Self-hosted Claude Managed Agents.**

The likely cause is `limits.max_streams_per_session` (`CMA_LIMITS__MAX_STREAMS_PER_SESSION`). It limits how many event streams clients can hold open for one session and its threads, counted on each server. The default is `64`. At the limit, a request to open one more stream gets a `429` error.

Streams for the session's threads count together with streams for the session itself, so include both in your tally. To fix it, close streams that clients no longer need, or raise the value. A value of `0` turns the limit off.